Plan mode is a feature of Claude Code, Anthropic's agentic coding tool. According to Anthropic's "Claude Code: Foundations" webinar, it lets a user review the strategy before Claude Code executes it. The webinar teaches plan mode as part of handing Claude Code its first task, alongside installing the CLI and running the agentic loop on a live bug.